Version numbers 5, 5.1 and 5.5 are the only ones found in one platform's list for Messages API classifier refusals, with nothing at 5.2 or 5.6. At version 5 it has Claude Fable, Claude Mythos and Claude Opus; at 5.1, Claude Fable and Claude Mythos; at 5.5, Claude Opus, Claude Sonnet and Claude Haiku. Those eight models, for which safety-check declines have the status Available, make up the list for Amazon Bedrock, as opposed to Amazon Bedrock (bedrock-runtime).